**Educational options built into Claude Code's output**

People who wanted an educational style of output from Claude Code received two built-in choices on August 14, 2025, the release date of version 1.0.81. Their names were "Explanatory" and "Learning". Both belonged to a feature that made its debut in that very release, which Claude Code calls output styles.